**Q: Which Claude for Manufacturing skills exchange the downtime record, the variant manifest and the floor layout?**

Each is a handoff contract, a file in `shared/contracts/` defining the data that a producer emits and a consumer reads.

The `downtime-record.md` contract passes from `breakdown-diagnosis` to `daily-production-report` in chain 4. The `variant-manifest.md` contract passes from `design-space-explore` to `trade-study-report`, and it has no chain number assigned. The `floor-layout.md` contract, in chain 3, has the same skill on both ends: `daily-production-report` emits it during its setup turn, it is stored in the plant profile, and every later run of `daily-production-report` reads it.